**Is the old trick of putting an opening `{` in a final assistant message still the way to force JSON on Claude Opus 5.6?**

No. That technique is called prefill: the request ends with an assistant turn that you wrote yourself, so that the model continues from it. Claude Opus 5.6 answers such a request with a 400 error. Anyone who brings Messages API code over from Claude Opus 4.5 or Claude Opus 4.1 should treat this as a breaking change and remove the prefilled final turn.

You have two replacements. Structured outputs let you supply a schema for the response, which suits your JSON case. Instructions in the system prompt are the other option, and you can use them to state how the reply should look.